**We generated 12,000 tools from our internal APIs. Can tool search take them all at once?**

*Each endpoint became its own tool definition, and I planned to defer every one and let Claude search.*

Not in a single request. The tool search tool on the Claude API allows up to 10,000 tools with `defer_loading: true` per request, so 12,000 deferred definitions is 2,000 over the ceiling. Deferred tools are the ones kept out of the context window until Claude finds them through a search. Since the limit applies to each request, you can send different requests different subsets of the catalog, each with 10,000 deferred tools or fewer. At least one tool must also stay non-deferred, such as the search tool itself, or the API returns a 400.